**My check for `source` equal to `"custom"` stopped matching, and `directory` is missing from Skill versions. Did the Claude Skills API break?**

Those are intended differences that appear on requests without the `skills-2025-10-02` beta header.

With the header, an Agent Skill's `source` is a plain string, either `"custom"` or `"anthropic"`. Without it, `source` is an object, for example:

```json
{"type": "custom"}
```

Read `source.type` in place of the string comparison, and note that the example catalog value is `"anthropic_example"`.

As for `directory`, the version object includes it only in the beta shape, where it always equals the Skill's `name`. The current version object has no `directory` field, so code that relied on it can use the Skill `name`, which is the same value.